Tomás leads a team porting an iPad tutoring app to Unity. His list of video calls and callbacks comes from the existing iOS code, and he wonders whether the developers can start writing against that list straight away.

The Unity versioning and compatibility reference in the Zoom plugin for Claude advises a check first. The plugin is partner-built and lives in the anthropics/knowledge-work-plugins repository, and the reference belongs to its video-sdk skill. It says to treat the Zoom Video SDK Unity wrapper, the package for using the SDK from Unity, as a "potentially partial feature surface" compared with the native SDKs, meaning that it may not offer everything they do.

The step it prescribes is to validate each API or event used in the wrapper's reference docs before implementation. Tomás should go through his list item by item in those docs before assigning any coding work.